Ownership and marketplace type determine how a Claude Enterprise plugin gets a new version. If its marketplace is synchronized from Git, the change has to be made in the repository, and an upload through the Plugins API fails with `400`. If a member owns it, the upload is refused with `403`. The remaining case, a plugin that the organization owns in a `manual` marketplace, accepts uploads from a key with `write:plugins` at `POST /v1/organizations/plugins/{plugin_id}/versions`, which returns the new version.